An error result on a long MCP call in a Claude Managed Agents session with async tools (beta) does not prove that the MCP server stopped working. After a time limit, a rejected status check or repeated status check failures, Anthropic's server closes the call and never asks the MCP server to cancel. It does ask in two other cases: a request for input that the session can't supply, and a script that it ends, at an interrupt for example. Outside such cases, it keeps checking the status of the MCP Task until the end.